**Q: Our workstation's GPU has less than 40 GB of memory. I assume that rules out Binder Gauntlet completely?**

It doesn't. The guide for Binder Gauntlet, Anthropic's `binder-gauntlet` skill for designing de novo miniprotein binders, specifies one modern data-centre GPU with at least 40 GB of memory for a first run, but it adds that smaller cards work with smaller batches. The cost is time, because the run takes longer.

Check the rest of the machine as well. It must be able to run Claude Code, and it needs about 8 to 24 CPU cores. It also needs 100 GB of disk, which holds the model weights and the intermediate files. One GPU is enough for that first run.